**When rules reject token exchange for an issuer**

Token exchange is rejected by every rule that references a federation issuer once that issuer's archive field has a value. Someone checking for this condition with the Anthropic Terraform provider can list issuers and look at one attribute on each of them. The attribute is `archived_at`, found in the `items` list of the `anthropic_federation_issuers` data source, and a set value there means the referencing rules refuse the exchange.